Brendan MacLean, principal developer of the Skyline protein analysis software, chose to treat Claude Code as he would a new member of the MacCoss Lab. In his words: "I could introduce Claude through Claude Code to my large project as I would a trainee developer: by explaining enough to achieve a successful limited project and produce improved context for the next iteration." The idea came from noticing that his Claude.ai browser sessions started from scratch, as new developers do.